Requiring tests before Claude stops can be done with a rule that sets `event: stop` and `action: block` and checks the session transcript for test commands:

```markdown
conditions:
  - field: transcript
    operator: not_contains
    pattern: npm test|pytest|cargo test
```

When the transcript shows no test commands, stopping is blocked. The README of Anthropic's hookify plugin leaves this example switched off with `enabled: false` and advises, "Enable only when you want strict enforcement." The rule's name is `require-tests-run`.